A university's computing group shares one Google Kubernetes Engine (GKE) cluster between two projects. One is a research assistant on self-hosted Claude Managed Agents. The other is an assignment grader, built by another team, that also uses the Agent Sandbox add-on. The administrator migrating the assistant assumes that the grader is outside his work.

Step 4 of the move from Agent Sandbox `v1alpha1` to `v1beta1` reaches further than one namespace. Its loop lists objects across the cluster with `kubectl get "$type" -A` and patches each one:

```bash
kubectl -n "$namespace" patch "$type" "$name" --type=merge -p '{}'
```

The types covered are sandboxes, sandbox claims, sandbox templates and sandbox warm pools, whichever application created them. When other applications use Agent Sandbox, their objects must be migrated first, following the Agent Sandbox project's API migration guide. The administrator gets the grader's objects migrated, and then runs the loop.